An event-ticketing platform uses Claude Models on Google Cloud (Anthropic managed) to draft venue descriptions. Staging and production use different workspaces, and the developer is tired of editing a hard-coded ID before each deploy.

The Anthropic Python SDK's client for this offering is `AnthropicGoogleCloud`. It is in beta, and its dependencies are installed with `pip install "anthropic[google_cloud]"`. The current code passes the ID to the constructor as `workspace_id`, shown with a placeholder:

```python
from anthropic import AnthropicGoogleCloud

client = AnthropicGoogleCloud(workspace_id="your-workspace-id")
```

The alternative is the `ANTHROPIC_GOOGLE_CLOUD_WORKSPACE_ID` environment variable. The developer removes the argument and sets the variable in each environment:

```bash
export ANTHROPIC_GOOGLE_CLOUD_WORKSPACE_ID=your-workspace-id
```

Staging and production can then run identical code while each supplies its own workspace ID.